# Annotated trace: three `thinking_delta` events carrying titles

Below is part of a stream from the Claude Messages API. The request set `thinking.display` to `"titles"` and sent the `thinking-display-titles-2026-12-01` beta, which turns on thinking titles: one-line descriptions of Claude's current work that arrive during reasoning so an interface has progress to show.

```sse
event: content_block_delta
data: {"type":"content_block_delta","index":0,"delta":{"type":"thinking_delta","thinking":"Outlining the provisioning and replication setup step.\n"}}

event: content_block_delta
data: {"type":"content_block_delta","index":0,"delta":{"type":"thinking_delta","thinking":""}}

event: content_block_delta
data: {"type":"content_block_delta","index":0,"delta":{"type":"thinking_delta","thinking":"Outlining the bulk copy and change capture step.\n"}}
```

**First event.** One whole title travels in one `thinking_delta`, wrapped in a `content_block_delta` event, with a newline at the end. The client puts it on screen.

**Second event.** The `thinking` string is empty. Skip it and keep the previous title visible.

**Third event.** A newer title has come in for the same block (`index` 0). Replace the old line, since the latest title is the one to display.

The trace also invites three wrong conclusions:

- *Every block looks like this.* A thinking block may carry several titles or none at all. The client needs a progress indicator of its own, shown until a title turns up.
- *Titles follow a template.* Both lines here begin with "Outlining", yet code shouldn't match on that. The wording, the number and even the language of titles can change, so treat them as display text and never parse them.
- *Two short lines mean a small thinking bill.* Billing covers the full thinking tokens, however little title text reaches the client.